Before letting her team use a new tool, Fatima, a head of legal, asks what document it will actually hand back and where that document will be stored.

For the `/commercial-legal:review` skill in Anthropic's Commercial Counsel plugin, the result is a full review memo in the format of the review skill that was chosen. The routing decision, meaning which skill handled which document, is logged at the top. The memo works through the agreement deviation by deviation, supplies specific redline language, and names an approver. It is saved wherever the House style section of `~/.claude/plugins/config/claude-for-legal/commercial-legal/CLAUDE.md` says work product goes, so Fatima controls the location through that file. As with all of the plugin's output, the memo is a draft that a lawyer reviews, verifies and decides on.